The `cease-desist` skill, in the `ip-legal` plugin of Anthropic's `anthropics/claude-for-legal` repository, marks legal citations in its drafts with the placeholder `[CITE:___]`. Every such placeholder counts as unverified until a citator run has checked it. The skill also says that source attribution tags, which record where each citation came from, stay on the draft rather than being stripped out.